A quality assurance lead is uneasy about letting an AI agent loose on live tickets. She wants to limit what it can do, see what it did, and try it out first. With Zendesk's Claude-powered custom agents, customers decide which actions each agent is allowed to take. At the time of Anthropic's case study, Zendesk was also shipping ways to watch and test agents, including a log of every tool call, simulated conversations, and A/B testing, which compares two versions against each other. Abhinay Kathuria, Director of AI/ML at Zendesk, explained the demand: "Our customers are asking for exactly the same things we need internally." He named them as "A lot more agent observability, and how to test these agents in production."